**With sensitive topics enabled, is there anything Claude still refuses to remember?**

Yes. Turning on "include sensitive topics in memory" lets Claude save subjects like health, but certain information stays out of memory regardless. Anthropic's August 25, 2026 announcement lists sensitive identification numbers (SSN, government ID numbers, and the like), criminal history, immigration status, and anything that violates Anthropic's Acceptable Use Policy (AUP). The reason Anthropic gives is protecting users' safety and privacy. The omission is not silent: when Claude is unable to update its memory to include information of this kind, it tells you so.